**The rule engine**

The rule engine is the deciding component of the moderation pipeline in the Claude Cookbook guide "Content policy enforcement with Claude". It uses no model. Its job is to apply the compiled rules, which Claude produced from the written policy, to the fields that Claude extracted from the content. The same inputs always give the same verdict, and each result comes with a per-assertion audit trail. In the Python notebook the engine lives in `engine.py`:

```python
from engine import evaluate, validate_document
```